More than half of the input that used to miss the cache no longer does, even though coding sessions grew longer and heavier in context, a trend that would normally push cache misses up. Anthropic reported this drop of over 50% for Claude Code. It gave most of the credit to features added to Claude Code during the previous six months, rather than to the Claude Opus 5.5 model specifically.